**Closing the network paths that data could take**

Preventing an upload from the sandbox to an outside host starts with the network, since an unrestricted one gives a `bash` command a way to post files out. The agent's fetch tool has a list of domains of its own, which is a second place to restrict. In Claude Managed Agents (beta), these two controls are called limited networking and the `web_fetch` domain list. Neither is a guarantee, so some risk stays after both are set.